**Answering a teammate's prompt remotely, and two other additions**

When an in-process agent teammate asks for permission, the answer can come from Remote Control. To find a command, a user can search the command lists that `/help` shows. On macOS and Linux, a file name or labelled link in the terminal of Claude Code Desktop can be clicked. All three abilities were added in the 2.1.336 release of Claude Code.